**`resume` and `sessionStore` options for hybrid sessions**

The `resume` and `sessionStore` options of `query()` in the TypeScript Claude Agent SDK drive the hybrid session pattern, where containers stop when idle. `resume` takes a session ID looked up from your database by user. `sessionStore` takes a shared `SessionStore`: an object store, key-value store, database, or your own adapter. The Python equivalent is `ClaudeAgentOptions(resume=session_id, session_store=session_store)`. This example uses top-level `await`, so save it as `.mts` or set `"type": "module"` in `package.json`.

```typescript
import { query, type SessionStore } from "@anthropic-ai/claude-agent-sdk";

declare const userInput: string;
declare const sessionId: string;
declare const sessionStore: SessionStore;

for await (const message of query({
  prompt: userInput,
  options: { resume: sessionId, sessionStore },
})) {
  // ...
}
```